Copy editors at a magazine check each paragraph against the house style guide with a tool built on `claude-opus-5-6`. The guide is about 50KB and travels in the `system` prompt of every call, so the same text is paid for again with each paragraph.

Prompt caching is the Claude API's cost-saving tool for context that is sent repeatedly. In the Python SDK it can be switched on with one argument:

```python
response = client.messages.create(
    model="claude-opus-5-6",
    max_tokens=16000,
    cache_control={"type": "ephemeral"},
    system=style_guide_text,  # about 50KB
    messages=[{"role": "user", "content": "Summarize the rules for headlines"}]
)
```

The first request is billed at full cost. Later requests are cheaper, but only for the cached portion; input outside the cache and the generated output get no discount from it. The price of reading from the cache differs by model, so a savings forecast has to use the rate for the model actually called.